**My code reads `actor` from Claude's usage analytics rows as a string ID and keeps breaking. What shape is it?**

When you group by `actor` in the beta Usage and Cost Analytics API, each row's `actor` is an object, and its `type` field says which kind of actor it is. It can also be `null`, which marks usage that can't be attributed to any identity, so handle that case.

The actor is whoever a request is attributed to. There are four possibilities:

- a user
- a service account
- a federated cloud identity, meaning an AWS or Google Cloud principal, for organizations that access Claude through their cloud platform
- the API key itself, when none of the other three is behind the request